Sound engineers open a live-mixing helper minutes before a show and expect a fast first answer about the venue's rig. The helper runs on `claude-opus-5-6` with adaptive thinking, and its developer wonders whether the long equipment notes can be loaded in advance without switching reasoning off.

They can. A Claude API prompt cache pre-warm, sent with `max_tokens: 0`, writes the cache and returns no output, and it can match adaptive-thinking traffic. The warm-up carries the same `thinking` value and the same `effort` value as the real requests, because both are rendered into the prompt. Sharing constants in the Python SDK keeps them aligned:

```python
THINKING = {"type": "adaptive"}
OUTPUT_CONFIG = {"effort": "high"}  # example value, also used by real requests

client.messages.create(
    model="claude-opus-5-6",
    max_tokens=0,
    thinking=THINKING,
    output_config=OUTPUT_CONFIG,
    system=[{
        "type": "text",
        "text": RIG_NOTES,
        "cache_control": {"type": "ephemeral"},
    }],
    messages=[{"role": "user", "content": "warmup"}],
)
```